Partway through planning a wedding seating chart, an agent on Claude Sonnet 5 is switched to deeper reasoning, and a few requests later it gains a venue-lookup tool. Both requests cost noticeably more than their neighbors.

With prompt caching on the Claude API, changing the top-level effort setting or adding a tool mid-session forces tokens that were already cached to be written to the cache again.

Anthropic measured this on August 24, 2026, with a triage agent on Claude Sonnet 5 and the 5-minute cache. Moving from low to default effort rewrote 39,000 cached tokens, and the added tool rewrote 60,000. Cache reads fell to 85% of prompt tokens, against 91% in sessions with no changes. In the same test, making both changes on the first request after a compaction (a summary of earlier turns) held reads at 91%, which gives the developer a cheaper moment to use.